Say an organization has several Claude workspaces and wants one AWS KMS key to be limited to only two of them. Customer-managed encryption keys (CMEK) allow that as an option on top of the standard key policy, whose `kms:EncryptionContext:anthropic:org_uuid` condition must still be kept or verification fails. The chosen workspaces are specified by listing their compartment IDs.